Buried in the configuration of a pet-grooming booking assistant is a file of certificate fingerprints. The back end refuses to talk to Claude unless the server presents one of them. A new hire asks whether the file can stay.

It should go. The practice is called certificate pinning, and the certificates behind the Claude API are being replaced. Three hosts are changing to TLS certificates with P-384 keys:

- `api.anthropic.com`
- `platform.claude.com`
- `claude.ai`

For these hosts, remove any pin on a leaf certificate (the server's own) or on an intermediate certificate. Then check now, without waiting for a failure, that the client or proxy supports P-384. A request to `https://code.claude.com/docs` with the same client, proxy, and TLS settings performs that check. Most clients need no changes, so the work may end once the pins are deleted and the test succeeds.